**Get Current Organization**

Get Current Organization is a Claude API endpoint that retrieves information about the organization associated with the authenticated API key. It is a GET request, and its path ends in the fixed word `me`, with no organization ID to fill in:

```http
GET /v1/organizations/me
```

The organization described in the response is the one tied to the key that authenticated the call.